An appliance repair company lets customers show a broken dishwasher to an agent over video from its iPhone app. Hana is refactoring how the app handles incoming links, and she plans to move the link that brings a customer back into a video session into a general router with no tie to the video code.

The partner-built Zoom plugin for Claude advises against that. Its `contact-center/ios` skill, which covers the Zoom Contact Center SDK for iOS, states this hard guardrail: "Keep rejoin URL handling connected to the video service path."

The SDK's video service is `videoService`, and the rejoin flow is one of the topics the skill covers; "handleRejoinVideoOpenURL" is among its triggers. However Hana reorganizes her link handling, the rejoin URL has to stay connected to the video service path.